The heartbeat interval in the Model Context Protocol (MCP) Events extension (SEP-3415, created 2026-10-05) is suggested by the client and granted by the server, and the server's answer is authoritative. Webhook TTLs follow the same suggest-and-grant pattern. A fixed interval was rejected because each side has constraints the other cannot see. Clients on flaky networks want to notice disconnects sooner, mobile clients want fewer wake-ups, servers want to bound the work spent on idle streams, and an intermediary on either side may close idle connections.